**Q: A colleague told me the Flourish Connector only has a tool for creating new charts in Claude, and nothing for copying or updating one. True?**

That is mistaken. The Flourish Connector's listing in the Claude marketplace does include `flourish_create_visualisation`, but it also names a duplicate tool, `flourish_duplicate_visualisation`, and three update tools. The update tools are `flourish_update_visualisation_data_bindings`, `flourish_update_visualisation_data` and `flourish_update_visualisation_settings`, so data bindings, data and settings each have an update tool of their own. Together, the create, duplicate and update tools make up five of the ten tools that the plugin lists; the remaining five have "list" or "get" in their names.